# Request log walkthrough: three calls in a Claude Fable 5.1 tool loop

A data-cleaning agent on Claude Fable 5.1 calls the Claude API with two betas enabled on a platform that supports them: `mid-conversation-system-clear-at-2026-08-21` for one-turn reminders and `mid-conversation-output-config-2026-07-01` for per-message effort.

**Call 1.** The Python harness returns tool output in a user message and appends a reminder that renders for one turn. The cache breakpoint goes on the user turn, because a `clear_at` message is not cache-eligible and `cache_control` on it produces a 400.

```python
tool_results[-1]["cache_control"] = {"type": "ephemeral"}
messages.append({"role": "user", "content": tool_results})
messages.append({
    "role": "system",
    "content": "Report row counts after each step.",
    "clear_at": "next_user_message",
})
```

**Call 2.** More `tool_result` blocks arrive, and a second copy of the reminder is appended after them. The first copy is now cleared: it adds no input tokens but is still part of the prefix, so the harness leaves it untouched. Without the beta, the equivalent is a `text` block after the `tool_result` blocks in the same user message, with earlier copies also kept. On Claude Sonnet 5.5, neither form should follow every tool result, since that model can ignore them.

**Call 3.** After another turn consisting only of `tool_result` blocks, the harness sends no reminder and changes effort instead:

```python
messages.append({
    "role": "system",
    "content": [],
    "output_config": {"effort": new_effort},
})
```

The response to this call still runs at the old effort. A change placed after a turn of nothing but `tool_result` blocks is held until the next user turn that brings new input, such as the analyst's next question.